**Get Activity Summaries and List User Activity (Claude API)**

Get Activity Summaries and List User Activity are two analytics operations among the Claude API's beta Organization endpoints. They differ in scope and in time span. Get Activity Summaries returns activity summaries for the whole organization over a date range. List User Activity returns activity for each user on a given day, and it uses cursor-based pagination, delivering results in pages.

```
GET /v1/organizations/analytics/summaries
GET /v1/organizations/analytics/users
```